**Textbook passage: where the EFS boundary sits on Amazon Bedrock**

Enterprise Frontier Safeguards (EFS) keeps retained prompts and responses in storage that the customer controls. On Claude Platform, EFS instructions distinguish a workspace with EFS on from a workspace without it. A platform, which is a company serving Claude to its own end customers, draws that line differently when it runs on Amazon Bedrock.

On one side stands the end customer's Bedrock project. It fills the role of the workspace with EFS on, and it is linked to the user profile that identifies the customer to Anthropic. EFS is on for each such project and off for the AWS account. On the other side there is no container: where Claude Platform instructions call for a workspace without EFS, the platform sends requests without a project, and Amazon stores and reviews whichever of them are retained. An end customer who stays on this side still has a user profile, created without the attestation.

Those two mappings are part of a set of five changes to apply when reading EFS pages written for Claude Platform:

| Claude Platform topic | Amazon Bedrock equivalent |
| --- | --- |
| Workspace with EFS on | The end customer's project |
| Workspace without EFS | Requests sent without a project |
| Storage setup | Done through AWS |
| Getting Safety Cases | Files only |
| Alerts for new Safety Cases | S3 event notifications |

A Safety Case is the record created when automated review finds possible misuse. EFS must not be used for traffic that includes protected health information (PHI), even when the platform has a Business Associate Agreement with its cloud provider.